Tail pricing compares Claude models on the hardest tenth of a workload and sets the median task aside. On a typical task every model looks similar, so the cheapest looks best. The bill, however, is decided by the tasks that the cheap model fails, since a failed attempt still bills its tokens and then the retry. The tail absorbs money even when nothing fails: in one 20-problem research run, two problems carried 43% of the spend.